**Where in a Messages API request does effort go? I assumed it sat next to `model` as its own argument.**

It's nested one level down, inside the `output_config` parameter. With the Python SDK and Claude Haiku 5.5:

```python
message = client.messages.create(
    model="claude-haiku-5-5",
    max_tokens=1024,
    output_config={"effort": "low"},
    messages=[{"role": "user", "content": "Summarize this ticket in 2 sentences: [ticket text]"}],
)
```

Here `client` is an `anthropic.Anthropic()` instance. On Claude Haiku 5.5, effort is the main control for speed and for cost, so this one setting affects both how long you wait and what you pay. Of the effort levels, `low` is the cheapest and the fastest. When you use it, keep `max_tokens` large enough to leave room for thinking, as the 1024 above does.